Crop reports for a farm-management service kept getting cut short at $3, so the developer raised the limit on the deployment that launches them to $8. A report that was already underway still paused at about $3.

Claude Managed Agents (beta) copies a deployment's budget onto each session at the moment the deployment starts it. A later change reaches only sessions started afterward, and running sessions keep the cap they were given. The copy also means that the figure bounds each run separately, so ten runs at $8 each are not held to $8 in total.

To continue the paused report, update that session directly, as in this Python call with the amount in cents:

```python
client.beta.sessions.update(
    session.id,
    budget={
        "type": "limit",
        "max_list_cost": {"amount": "800", "currency": "USD"},
    },
)
```

The new value must be strictly greater than the session's consumed list cost, reported as `usage.list_cost`.